A publisher's guidebook tool researches lodging, food, and trails for each region using helper agents. The developer has wired up the helpers but doesn't know what to tell the lead agent about them. She wants it to stay busy while they work and to step in when one starts researching the wrong town.

The lead agent is Claude Fable 5, and the helpers are subagents, which Claude Fable 5 dispatches in parallel more readily than prior models. Explicit guidance about when to delegate is recommended, and a sample delegation prompt takes two sentences:

```text
Delegate independent subtasks to subagents and keep working while they run. Intervene if a subagent goes off track or is missing relevant context.
```

The first sentence limits delegation to independent subtasks, such as lodging versus trails, and asks for continued work instead of waiting. The second names two reasons to intervene: a subagent that has gone off track, and one that lacks relevant context.